**90 operations across 17 tags**

Fifteen operations make Sessions the largest tag, followed by Video On-Demand with 9, Ticket Types with 8 and Reports with 7. Events and Exhibitors have 6 each. Event Access, Hubs, Speakers and Tickets have 5 each, while Attendee Actions and Video On-Demand Registrations have 4 each. Files has 3, and Co Editors, Emails, Registrants and Videos have 2 each. Together these 17 tags hold 90 endpoint operations on 52 path templates, the totals listed for the Zoom Events API in the Zoom plugin of Anthropic's `knowledge-work-plugins` repository.